**One token per agent and credential, across many sessions**

Suppose one agent in Claude Managed Agents runs ten sessions against the same MCP server with the same vault credential. Those ten sessions share a single access token. A second agent using that credential receives a different token, and the first agent holds another token for any other credential it uses. When an outcome evaluation or an inline agent makes the call, the token used is the one belonging to the session's agent. These are the sharing rules for workload authorization grants, the beta `wag` credential type.